`items` is the read-only attributes list returned by `anthropic_beta_rbac_role_permissions`, the data source in the public beta Anthropic Terraform provider that lists the permissions of an RBAC (role-based access control) role. Every entry in the list has two read-only fields. `action` is a String giving the action the permission grants on the resource, and `resource` is a set of Attributes describing what the permission applies to.

```hcl
output "permissions" {
  value = data.anthropic_beta_rbac_role_permissions.example.items
}
```